Two things must be in place before a local MCP server can reach Claude Managed Agents: credentials and an environment ID. Credentials come from `ant auth login` or an `ANTHROPIC_API_KEY` value in `.env`. The environment ID is the output of this command, saved to `.env` as `CLAUDE_ENVIRONMENT_ID`:

```bash
ant beta:environments create --transform id --raw-output < environment.yaml
```

Naming reachable agents in `ALLOWED_AGENT_IDS`, also in `.env`, is optional. The credentials and environment steps are done once when setting up the TypeScript MCP server quickstart, `mcp-server-typescript`, from Anthropic's claude-quickstarts repository.